**Briefing: Carrefour in the Claude Marketplace**

**What it is.** The Claude marketplace carries a plugin named Carrefour, meant for doing grocery shopping through Claude. Its page is claude.com/marketplace/plugins/carrefour, where an "Add to Claude" link appears alongside the description.

**How it presents itself.** The listing's descriptive text is in French. Its tagline, "Faites vos courses rapidement", translates as "Do your shopping quickly".

**What it says about cost.** One line of the listing deals with the budget: "Budget maîtrisé : profitez de vos avantages Club et cagnottez à toutes les courses." Two benefits are claimed in it. Users take advantage of their Club benefits, and they accumulate loyalty credit each time they shop, the action expressed by the verb "cagnottez". The heading "Budget maîtrisé" frames both as a means of keeping the budget under control. This is the listing's claim about the plugin.

**What tools it provides.** A tool is a named operation that the plugin offers to Claude. The Carrefour plugin has eight of them, listed in this order:

1. `set_pickup_mode`
2. `search_store`
3. `set_store`
4. `auto_select_delivery_location`
5. `get_user_info`
6. `search_products`
7. `search_multiple_products`
8. `add_to_cart`

Unlike the description, the tool names are in English. Three begin with `search_` (for a store, for products and for multiple products), and two begin with `set_` (for the pickup mode and the store). The other three are `auto_select_delivery_location`, `get_user_info` and `add_to_cart`.